# Glossary: terms for shaping and observing requests in the Anthropic Go SDK

These entries cover vocabulary that Go developers meet when they adjust Claude API calls made with `github.com/anthropics/anthropic-sdk-go/v2`.

**Functional options pattern.** A style of configuration in which settings are passed as function values. The SDK follows it, and its option-building functions live in the `option` package.

**`RequestOption`.** The value that a function in the `option` package returns. It is a closure, and its job is to mutate a `RequestConfig`. Both `anthropic.NewClient()` and individual calls accept these values.

**Override.** A per-call option that takes the place of a client-wide one. If the client was built with `option.WithHeader("X-Some-Header", "custom_header_info")`, all of its requests carry that header. A `client.Messages.New()` call that receives `option.WithHeader("X-Some-Header", "some_other_custom_header_info")` sends the second value instead.

**sjson path.** The syntax of the first argument to `option.WithJSONSet`, which says where in the JSON request body a value belongs. In `option.WithJSONSet("some.json.path", map[string]string{"my": "object"})`, the path is `some.json.path` and the map is the value written there. This is how a body field that is missing from the typed params gets sent.

**Middleware.** Request middleware, added with `option.WithMiddleware`.

**HTTP client.** The `http.Client` that carries requests. The SDK has a default one, and `option.WithHTTPClient` replaces it.

**Debug log.** The option `option.WithDebugLog(nil)`, which might be helpful during debugging.

**Tracer provider.** The OpenTelemetry component that an application registers in order to trace its work. Registration is the condition for the SDK's tracing support.

**Span.** The unit of OpenTelemetry tracing. Once a tracer provider is registered, each request that the SDK sends produces one span.